**`api_name` and `effort_level` in `default_model`**

Inside the `value` of the `default_model` setting, returned by the Compliance API at GET `/v1/compliance/organizations/{organization_id}/settings`, `api_name` identifies the organization-wide default model. It is null when the organization uses the model Anthropic recommends. `effort_level` is the effort level set for that model: `low`, `medium`, `high`, `xhigh` or `max`, or null when the model's own default applies.

This example uses Anthropic's recommended model at high effort:

```json
{
  "name": "default_model",
  "type": "default_model",
  "value": {
    "api_name": null,
    "effort_level": "high",
    "effort_level_enforced": false,
    "enforced": false
  }
}
```